Redis, MongoDB, Elastic and HashiCorp are named as recent license changers, so a reviewer should confirm that the version pinned carries the license the team believes it does. Three other situations also earn a flag: a dual-licensed package, where the choice of license may alter obligations; an unmaintained, deprecated package, where a supported replacement may exist; and a permissively licensed package with copyleft somewhere in its transitive dependencies. Claude raises these four flags under `oss-review`, the license review skill in the ip-legal plugin of Anthropic's claude-for-legal repository.